**Claim sources in a Claude Managed Agents workload authorization grant**

The claims of a workload authorization grant, the beta JWT that identifies a Claude Managed Agents agent to your authorization server, have three origins:

| Source | Claims |
| --- | --- |
| Anthropic | `iss`, `sub`, `iat`, `nbf`, `exp`, `jti`, `tenant`, `workspace`, `agent_id`, `platform` |
| Customer | `nickname`, `scope`, `aud_tenant` |
| Your authorization server's metadata | `aud` |

The customer is the organization that runs the agents.